# Worked example: following one request on Claude Platform on AWS

Suppose a team runs a product-description generator in a workspace on Claude Platform on AWS and has adopted Enterprise Frontier Safeguards (EFS), which is in beta. This example traces where the data from a single request ends up.

**Step 0: setup.** Before any request was sent, the team turned on EFS for the workspace. Choosing the workspace's storage and its key was part of that setup.

**Step 1: the request.** The application sends a prompt asking for a description of a desk lamp, and Claude generates a response.

**Step 2: the write.** On this platform the customer brings the storage. The team's bucket receives three categories of data:

- *Sealed Safety Data* holds the prompt, the response, and the model's reasoning, all encrypted in Anthropic's format.
- A *Transcript* is a readable copy of the prompt and response, intended for the team to read.
- *Safety Correspondence* consists of Safety Cases, Safety Notices, and the team's Safety Case Responses. The lamp prompt and its answer will not show up here, because this category never contains prompts or responses.

**Step 3: deletion.** After the response has been generated and the prompt and response have been written to the team's bucket, Anthropic promptly deletes them.

**Step 4: afterward.** The stored data is governed by the team's own access policies and audit logging. An engineer who wants to reread the lamp description looks at the Transcript, since that is the copy made for people on the team. If a Safety Case arrives for the workspace, the team is the party that reviews it.